Speculative prompt caching is the Claude API pattern in which a one-token request loads a large context into the prompt cache before the user's question is submitted. Its best practice on timing is to start the warming as early as possible. The Claude Cookbook gives a concrete trigger: the moment a user focuses an input field. Warming then proceeds in the background, in parallel with the typing, so that the real request can be served from a warm cache.